Closing the incident ticket means undoing every temporary change, or so the new hire at a drone-footage tagging startup believes. One change from the rollback of self-hosted Claude Managed Agents is still in place: session files no longer expire.

That one is meant to outlast the incident. Idle cleanup deletes a session's `/workspace` files after a set idle time, and turning it back on is a later step. It stays off while either condition applies:

- The deployment runs 0.17.x or earlier. Wait until the next upgrade.
- A backup was restored recently. Wait until the usual idle limit, such as 7 days, has passed since the restore.

Until then, idle sessions keep their files, so a follow-up task should cover watching disk space. Once neither condition applies, copy the files worth keeping and put the limit back. Sessions already past it can lose their files within minutes.